**Getting deleted text back in Claude Code**

Text cut from the Claude Code prompt with a word or line deletion shortcut, for example `Ctrl+W`, `Ctrl+U`, or `Ctrl+K`, can be put back. The most recent deletion returns with `Ctrl+Y`. If an earlier deletion is the one you want, paste first and then step through the older entries with `Alt+Y`, which is meant to follow `Ctrl+Y`. Mac users need their terminal set to treat Option as Meta before that cycling key works.